**Where fallback models go when the Claude SDK does the retrying**

Fallback models for SDK-driven refusal retries belong in the middleware's configuration, never on the request. Leave the `fallbacks` parameter on a request and the call stops with an SDK error before it reaches the API. The entries themselves need no reshaping, since the middleware's ordered list takes entries shaped like those of `fallbacks`; supplying no entries disables it. This list is the fallback list option of the client-side refusal fallback middleware, in beta across the seven Claude SDKs that have it.